# How to Set Up Claude Code to Deny Calls Rather Than Wait for Approval

These steps enable `permissions.denyInsteadOfPrompting`, the Claude Code setting under which a tool call that would otherwise pause at a permission prompt for your approval is denied while the turn goes on.

1. **Check your version.** The setting is available from Claude Code 2.1.319.

2. **Confirm that your kind of session is covered.** It works in the VS Code extension, local desktop sessions, terminal sessions and `-p` runs, and it also works in subagents and agent teams.

3. **Put the value in the right place.** As an individual, set `permissions.denyInsteadOfPrompting` to true in your user settings. An organization sets it in managed settings instead. Those are the two routes, and a repository is unable to set it on a user's behalf.

4. **Decide whether to add auto mode.** Claude Code's auto mode can be paired with this setting. In that combination, every call that would still require a prompt is denied.

5. **Account for the tools Claude loses.** While the setting is on, Claude no longer has its question and plan tools. For work in which you want Claude to ask you something, Anthropic advises keeping the setting off.

For example, a developer preparing an unattended agent team run on Claude Code 2.1.319 would set the value to true in user settings, and would turn it off again before a session in which Claude's questions are wanted.